A library kiosk stores streamed tool arguments in one shared variable, and its Python author wants each call's text kept apart and parsed safely. With the Anthropic Python SDK, a dictionary keyed by `event.index` gives every `tool_use` block on the Claude Messages API its own string:

```python
import json
import anthropic

client = anthropic.Anthropic()
tool_inputs: dict[int, str] = {}

with client.messages.stream(
    model="claude-opus-5-6",
    max_tokens=1024,
    tools=[{
        "name": "find_book",
        "description": "Search the catalog by title",
        "eager_input_streaming": True,
        "input_schema": {
            "type": "object",
            "properties": {"title": {"type": "string"}},
            "required": ["title"],
        },
    }],
    messages=[{"role": "user", "content": "Do you have Moby-Dick?"}],
) as stream:
    for event in stream:
        match event.type:
            case "content_block_start" if event.content_block.type == "tool_use":
                tool_inputs[event.index] = ""
            case "content_block_delta" if event.delta.type == "input_json_delta":
                tool_inputs[event.index] += event.delta.partial_json
            case "content_block_stop" if event.index in tool_inputs:
                raw_input = tool_inputs[event.index]
                try:
                    parsed = json.loads(raw_input)
                except json.JSONDecodeError:
                    print(f"Invalid tool input: {raw_input}")
                else:
                    print(f"Tool input: {parsed}")
```

The start event creates the entry, each delta extends it, and the stop event triggers the parse. The `try`/`except json.JSONDecodeError` matters because `eager_input_streaming` turns on fine-grained tool streaming, where the server skips validation and the string is not guaranteed to be valid JSON.